**Q: We've built against Zoom's APIs for years. My understanding is that if the Team Chat API supports creating channels, our integration can always create them and nothing on the account side gets in the way. Is that correct?**

No. API support alone does not guarantee it. The team-chat skill of the Zoom plugin for Claude, a partner-built plugin in Anthropic's knowledge-work-plugins GitHub repository, lists this among its pitfalls: "Admin policies may prevent channel creation." The same skill describes creating channels through the Zoom Team Chat API as a typical use case only where both the API and account policy support it. When a channel creation attempt fails, the policies set by the account's Zoom admins are one possible reason to check.